# Design Note: The Evaluator-Optimizer Pattern for Claude Workflows

## Pattern

The evaluator-optimizer is a common pattern for workflows, which are predetermined series of calls to Claude. It has two roles and a loop that connects them.

- **Producer:** receives the input and creates output.
- **Grader:** judges that output against criteria.
- **Feedback loop:** a rejection sends the Grader's feedback back to the Producer, which uses it to improve the output.
- **Acceptance:** submissions and feedback keep going back and forth until the Grader accepts the output.

## A concrete instance

An "Image to CAD" app, which builds a 3D model from a picture of a metal part, shows the pattern at work. Claude using the CadQuery library to model and render the part is the Producer. Grading happens when Claude compares the rendering with the original image. Any issues found there are fixed, and the new attempt is graded again. Claude thus takes part in both roles.

## Reasons to adopt it

Recognizing workflow patterns gives a developer repeatable recipes for implementing features. The evaluator-optimizer has worked well for other engineers, so it is worth considering for new Claude applications. Starting from a proven pattern can save significant time and helps a team avoid common pitfalls that others have already solved.

## Limit

A pattern is a starting point and does not implement itself. Selecting the evaluator-optimizer tells the developer which parts are needed, but the actual code for the Producer, the Grader and the loop between them still has to be written.